**Q: What naming pattern should I type into autocomplete to find the classes for defining Claude tools in C#? And where are the types for the tool call and its result?**

The pattern depends on the endpoint. In the Anthropic C# SDK, tool definition classes for non-beta calls (`client.Messages.*`) follow `Tool*` and belong to `Anthropic.Models.Messages`. For beta calls (`client.Beta.Messages.*`), start typing `BetaTool`, because those definitions follow `BetaTool*` and belong to `Anthropic.Models.Beta.Messages`.

For the call and its result on the non-beta path, look for `ToolUseBlock` and `ToolResultBlockParam`. Both sit in `Anthropic.Models.Messages` next to the `Tool*` classes, so one import gives a non-beta tool flow its definitions and both block types:

```csharp
using Anthropic.Models.Messages;
```